**Querying and updating investor data through Claude**

A user who wants to look up investor data, change it, check performance benchmarks, handle regulatory reporting, generate an annual general meeting (AGM) deck or extract a firm's brand can find these jobs grouped in one Claude marketplace listing. The skills behind them are write-capable and run through the Carta MCP server. That listing is the plugin called Carta Investors.